# Upgrade note: Claude Code errors whose behavior depends on the version

Advice written for one Claude Code release can mislead on another. These three version boundaries changed how bad input was reported.

| Version | Before it | From it on |
| :- | :- | :- |
| v2.1.205 | An invalid `--json-schema` schema gave unstructured output and no error | The invalid schema is reported and `claude` exits with code 1 |
| v2.1.214 | The `--settings` file was read with no size check | Files over 2 MiB are refused |
| v2.1.318 | A blank `~/.claude.json` with no backup was called corrupted | It gets its own "was empty" message |

**v2.1.205 and `format`.** Older releases also treated every schema using the `format` keyword as invalid. Now a property such as `"format": "email"` is accepted. Acceptance isn't validation, because Claude Code regards `format` as an annotation and leaves it unenforced.

**v2.1.214 and memory.** Without a size check, pointing `--settings` at a multi-gigabyte file or at a device file like `/dev/zero` made memory grow without bound. An oversized file now ends startup with exit code 1 and `Error: Settings file exceeds the 2MiB limit:` followed by the path. Supply a regular JSON settings file under 2 MiB.

**v2.1.318 and blank configuration.** The newer startup message reads:

```text
Claude configuration file at /home/user/.claude.json was empty and no backup holds anything: starting with defaults.
```

It says that the named file was blank, that none of its `.backup` copies had content, and that Claude Code is running on defaults for whatever the file holds. Recreate what you had, for instance `user` and `local` scope MCP servers through `claude mcp add` in a terminal, and sign in again if prompted.